With `org:billing_attribution` as the only scope that a customer approved, the customer has no token of their own. This deprecated scope is part of Linked billing, a beta feature of Claude Platform that charges your product's Claude usage to the customer's Claude organization. One billing route remains for such a customer: your back end authenticates as the app's operator service account and bills the customer under that identity. Billing through a customer's own access token isn't possible for this approval.